A school district's scheduling bot drives a desktop timetable program through Claude's computer use feature. It runs on Amazon Bedrock with Claude Opus 5.5 and works well. The developer plans a move to Google Cloud and assumes the tool configuration can be copied across.

It can't. At the September 22, 2026 launch of Claude Opus 5.5 (`claude-opus-5-5`), computer use differed by platform:

| Platform | Computer use on Claude Opus 5.5 |
|---|---|
| Claude API | `computer_toolset_20260801` required; `computer_20251124` returns a 400 error |
| Claude Models on Google Cloud (Google managed) | `computer_toolset_20260801` required; `computer_20251124` returns a 400 error |
| Amazon Bedrock | `computer_20251124` keeps working |

As part of the migration, the bot's earlier `computer_20251124` tool has to be replaced with the `computer_toolset_20260801` toolset. The Bedrock deployment can keep its existing tool until the cutover.